Holly Tang and Austin Burgess finished first with Tekton, Tanmayi Priya Dasari and Tejas Prabhune finished second with Sim Francisco, and Jake Stevens and Mauricio Pereira finished third with Custom Universe. These three two-person teams were the winners that Anthropic profiled on June 17, 2026, in "Meet the winners of our Claude Opus 4.8 Build Day hackathon," an article about what each team built and how it used Claude.